Under API version `2026-10-21`, the Claude API checks content blocks against the role of the message that holds them. A `document` block placed directly in an `assistant` message returns a 400 error. A `text` block whose `citations` field is non-empty returns a 400 error when it sits in a `user` message. Both are validation failures of type `invalid_request_error` and are not retryable.